**Questions from a new teammate about Claude Managed Agents and the `ant` CLI**

*Why is there a file called `./agents/summarizer.md` in our repository?*

It is the file for one of our agents. The `ant apply` command of the `ant` CLI lets a team keep Claude Managed Agents resources, including agents and environments, as files, so they are version-controlled with the rest of the repository.

*I need the agent's ID. Where do I look?*

Open `claude-lock.json` after `ant apply` has run. Under `resources` you will see entries whose names come from the files, so the entry for our summarizer is called `./agents/summarizer.md`. Its `id` field holds the value that you want. The environment's entry has an `id` too.

*What can I do with those two IDs?*

Start a session. Both the agent and the environment must already exist, and then this command works from the shell:

```bash
ant beta:sessions create \
  --agent agent_011CYm1BLqPXpQRk5khsSXrs \
  --environment-id env_01595EKxaaTTGwwY3kyXdtbs \
  --title "Summarization task"
```

The reply is JSON. Among its fields are the session's `id`, for example `session_01JZCh78XvmxJjiXVy3oSi7K`, and a `status` such as `"running"`. The flag for the agent is `--agent`, while the flag for the environment is `--environment-id`.

*Do I have to type all of these commands myself?*

No. Claude Code can run the `ant` CLI on your behalf, provided that the CLI is installed and authenticated. Ask it something like "List my recent agent sessions and summarize which ones errored." It issues the `ant` commands, parses their structured output and uses the results to finish the request. Nobody has to write integration code for this to work.